**Q: A shell command that Claude Code left idling in the background disappeared when my machine got tight on RAM. Is that a bug?**

It may well be intended behavior. Claude Code 2.1.193 (June 25, 2026) added automatic memory-pressure reaping for idle background shell commands, meaning that background commands sitting idle can be cleaned up when memory is under pressure. The feature is automatic, so you didn't have to enable anything to get it.

If you want those idle commands left alone, disable the reaping with an environment variable before you start Claude Code:

```bash
export CLAUDE_CODE_DISABLE_BG_SHELL_PRESSURE_REAP=1
```

Run `claude --version` to see whether your install is 2.1.193 or later, which tells you if this feature could be the cause.